Next week Lucía, a solutions engineer, has to show a prospective customer a working example of ONLYOFFICE document editing in a browser. She has no project yet, and she also wonders which parts should be throwaway and which could be kept for real use.

For starting with nothing, the ONLYOFFICE Developer Tools plugin in the Claude marketplace includes the `doceditor-integration` skill. It offers guidance for generating a whole ONLYOFFICE Document Editor sample or demo integration from scratch, and it applies to v8.2.0 and later.

Two of its topics match Lucía's situation. Project scaffolding gets the initial project set up. The decision between a reusable backend and a sample UI speaks to her question about what is worth keeping. The same plugin's `doceditor` skill is narrower, covering the editor's own API contract, while `doceditor-integration` concerns the complete sample.